# Worked Example: Reading a List Session Thread Events Response

Suppose a developer wants to see what a customer and an agent said in one thread of a Claude Managed Agents session. They call List Session Thread Events, a beta endpoint of the Claude API, and receive this 200 response:

```json
{
  "data": [
    {
      "id": "sevt_011CZkZGPp1iBcp4kaQSihUm",
      "content": [
        {
          "text": "Where is my order #1234?",
          "type": "text"
        }
      ],
      "type": "user.message",
      "processed_at": "2026-03-15T10:00:00Z"
    },
    {
      "id": "sevt_011CZkZHPq1jCdq5mbRTjiVn",
      "content": [
        {
          "text": "Let me look up order #1234 for you.",
          "type": "text"
        }
      ],
      "processed_at": "2026-03-15T10:00:00Z",
      "type": "agent.message"
    }
  ],
  "next_page": "page_MjAyNS0wNS0xNFQwMDowMDowMFo="
}
```

*What is in `data`?* Two `BetaManagedAgentsSessionEvent` objects, both from the requested thread. The endpoint orders this array by `processed_at`, and these two events happen to share the timestamp `2026-03-15T10:00:00Z`.

*Who said what?* The event-level `type` answers that. The first event is a `user.message` asking about order #1234, and the second is an `agent.message` offering to look it up. That field differs from the `type` inside each `content` block, which is `text` in both events and describes the block.

*How are the two events told apart?* Each carries its own `id`, here `sevt_011CZkZGPp1iBcp4kaQSihUm` and `sevt_011CZkZHPq1jCdq5mbRTjiVn`.

*Is this the whole thread?* The `next_page` field is null only when no more results exist, and here it holds a string. That string is an opaque cursor for the following page, so the developer treats it as a token and passes it unchanged in the optional `page` query parameter of another request.